In the investment-banking plugin of Anthropic's financial-services GitHub repository, the datapack-builder skill's final delivery checklist has a documentation group for the data pack, a standardized Excel workbook of financial data. Every data cell must be cited from its source with comments and links, using document page numbers, URLs or data source references. All normalization adjustments must be explained, assumptions must be documented with rationale, and any data limitations must be noted.